**Is there anything in the Claude marketplace that helps build SAP Fiori apps, or do I have to scaffold them all by hand?**

There is. The Claude marketplace lists a connector called the SAP Fiori MCP Server, and its job is to generate and adapt SAP Fiori elements applications with AI coding assistants. That covers two kinds of work: creating an application, and changing one. The listing's own description begins: "Generate and adapt SAP Fiori elements applications with AI coding assistants." Among the tools it provides, two carry generation in their names, `generate_fiori_app_odata` and `generate_fiori_app_cap`. The listing page has an "Add to Claude" button for adding the connector.